**Does the new license mean code changes, and does it reach our pinned versions?**

*We run `anthropic` 2.0.0 in one Python service, an older release in another, and the `ant` CLI in CI. I heard the license changed. What do I need to do?*

No code has to change. The Claude API SDKs and the `ant` CLI use the Apache License, Version 2.0, starting with the first versions that use API version `2026-10-21`. For Python that is `anthropic` 2.0.0, and for the CLI it is `ant` 2.0.0. Earlier versions remain under the MIT License, so your service on the older release is still using MIT-licensed code. If you keep a record of dependency licenses, update the entry for each package as you upgrade it.